Claude Code found an unexpected role on Anthropic's Product Design team, according to the company's article of July 24, 2025. The team used the agentic coding tool to map out error states, logic flows and system statuses. That mapping identified edge cases during design, where they would otherwise have surfaced in development. Anthropic said the practice improved initial design quality and saved hours of debugging later on.